# Decision guide: how long should extra reasoning last in Claude Code?

Claude Code's effort level sets how much Claude reasons before it answers. The right control depends on how long the change should hold.

**One turn.** Put `ultrathink` anywhere in the prompt. Claude Code recognizes the keyword and adds an in-context instruction asking for deeper reasoning on that turn, leaving the session's effort setting untouched. Writing "think", "think hard" or "think more" triggers nothing special, because those phrases travel as ordinary prompt text.

**One skill or subagent run.** Set `effort` in the frontmatter of its markdown file. For a skill, the level lasts until the turn in which it runs ends, or through the forked subagent's run when the skill has `context: fork`. For a subagent, it lasts while the subagent runs, unless its invocation overrides it.

**One session.** Three controls leave later sessions alone:

- `--effort` with a level name at launch, as in `claude --effort xhigh`
- `Shift+Up` for the next higher level and `Shift+Down` for the next lower one, pressed in the prompt input (these have version and connection requirements and are not available on a Claude apps gateway)
- the effort control on a phone or browser connected through Remote Control, on Claude Code v2.1.234 or later

**Future sessions too.** Type a level after the command, such as `/effort high`. In an interactive session on your machine, `low`, `medium`, `high` or `xhigh` set this way is saved as your default for that model, while `max` holds for the current session only. Running `/effort` alone opens an interactive slider.

**Undoing a saved choice.** `/effort auto` clears the level saved for the active model.